Consistent cell padding in a generated Word table comes from setting `margins` once on the table, which avoids repeating them per cell. Compatibility comes from stating widths twice, in the table's `columnWidths` array and again on each cell. Borders go the other way: they belong on individual cells, not on the table, and no cell may lack a Paragraph. These guidelines for the `docx` library's `Table` and `TableCell` classes are given in the DOCX Library Tutorial of Anthropic's resume-generator demo (claude-agent-sdk-demos).

```javascript
// On the Table
columnWidths: [4680, 4680],
margins: { top: 100, bottom: 100, left: 180, right: 180 },
// On each TableCell
width: { size: 4680, type: WidthType.DXA },
```